In the Claude marketplace, a developer tier of Verified signals that Anthropic has verified the identity of the developer behind a plugin. Someone browsing the Engineering or Code category will find that label on a Python tool from MSApps that supplies type errors, go-to-definition, find references and hover via Pyright. That listing is MSApps Python LSP.